**Can we use an Azure Key Vault key when AWS manages our Claude account?**

*Our keys are mostly in Azure, but the Claude Console sidebar reads "Account managed by AWS". I also can't tell which role I should ask for.*

That sidebar label means you're on Claude Platform on AWS, and its customer-managed encryption key (CMEK), the key you hold so Anthropic can encrypt certain data at rest, is kept in AWS KMS. Azure Key Vault is an option for Claude Platform and Claude Enterprise. The role to request is Admin. Follow the dedicated Claude Platform on AWS setup page, which is separate from the AWS KMS page written for Claude Platform and Claude Enterprise, even though both involve AWS KMS.